**We have an old federation issuer in our Claude API organization that we no longer want. I assumed I'd send a DELETE to its URL. Is that how it works?**

No, the documented operation is Archive Federation Issuer, which is a `POST` to an `/archive` sub-path. The Claude API lists three endpoints for a single issuer:

```
GET  /v1/organizations/federation_issuers/{federation_issuer_id}
POST /v1/organizations/federation_issuers/{federation_issuer_id}
POST /v1/organizations/federation_issuers/{federation_issuer_id}/archive
```

The first retrieves the issuer, the second updates it, and the third archives it. Each of the three requires an OAuth access token with the `org:admin` scope, from `ant auth login --scope org:admin` or a workload identity federation rule. Admin API keys are not accepted.